**Q: Does a `github_repository` mount give a Claude Managed Agent everything it needs to go from bug fix to pull request? I assumed mounting the repo means GitHub is fully wired up.**

It covers the editing and pushing, but not the pull request. In Claude Managed Agents, a `github_repository` mount is filesystem-only: it puts the repo's files in the session's sandbox. Creating a PR goes through the GitHub MCP server, which the agent has to declare as well.

The working sequence has three steps:

1. Edit the files inside the mount.
2. Push the branch with the `bash` tool.
3. Open the PR by calling the GitHub MCP server's `create_pull_request` tool.

Plan for two credentials. The mount takes an `authorization_token`, and the GitHub MCP server needs its own credential in a vault.